**Reading state and timing after a stop request**

To check a work item's status after asking the Claude API to stop it, look at `state`, whose example value is `"queued"`. Timing information is in `created_at`, `acknowledged_at`, `started_at`, `latest_heartbeat_at`, `stop_requested_at` and `stopped_at`. The nested `data` object has its own `id` and `type: "session"`, while the top-level `type` is `"work"`. The remaining fields are `id`, `environment_id`, `metadata` and `secret`. Together they make up the example 200 response of the beta Stop Work endpoint for self-hosted environments, `POST /v1/environments/{environment_id}/work/{work_id}/stop`.